Before catching a train, a technical writer wants Claude Code on her desktop ready for work she will send from her phone. She likes a particular permission mode and wants it in place from the start.

Remote Control server mode, which makes local Claude Code sessions reachable from claude.ai/code and the Claude app, takes `--permission-mode <mode>` to set the starting permission mode:

```bash
claude remote-control --permission-mode acceptEdits
```

The flag accepts `manual` as an alias for `default`, so either word selects the same mode. A typo shows up right away: an unrecognized mode stops the server at startup and lists the valid modes, so she can correct it before leaving. The flag goes after `remote-control`. Her desktop must stay on, and she needs a Pro, Max, Ultra, Team, or Enterprise plan, since API keys are not supported.